**Q: Claude Code won't write a file outside my project folder. Can I just switch permission modes to get past it?**

Not if `permissions.blockWritesOutsideWorkingDirectories` is on. With that setting, Claude Code refuses a file write to a path outside the session's working directories in every permission mode. The failed tool call shows one of these messages:

```text
<path> is outside <dirs>; the permissions.blockWritesOutsideWorkingDirectories setting blocks writes outside the working directories. Ask the user to add the directory with /add-dir, or to remove that setting and restart Claude Code.
```

```text
<path>: Writes outside the working directories are blocked (permissions.blockWritesOutsideWorkingDirectories). Add the directory with /add-dir, or remove that setting and restart Claude Code.
```

When Claude shouldn't be writing to that location in the first place, you don't need to do anything.